A legal operations manager at a mid-sized firm has lawyers in several specialties, plus a partner who supervises students on the side. She wants to know whether Claude offers packages matched to each kind of practice or only one general legal tool.

Anthropic's Claude for the legal industry guide lists twelve plugins designed for legal professionals: Commercial Legal, Corporate Legal, Employment Legal, Privacy Legal, Product Legal, Regulatory Legal, AI Governance Legal, IP Legal, Litigation Legal, Law Student, Legal Clinic, and Legal Builder Hub. A plugin is a single installable package that bundles skills, subagents, and connectors for a practice area. Because lawyers have different areas of expertise, these twelve expand beyond Anthropic's initial legal plugin, launched in early 2026. Anthropic-built plugins are open source, so her firm can install them as shipped or fork them to swap in its own playbooks.